**Q: "Cannot find symbol: ResourceUpdateParams." I already import from `com.anthropic.models.beta.sessions`, where my GitHub mounting class lives. Aren't they in the same package?**

They aren't. In the Anthropic Java SDK, the two classes used for GitHub repositories in Claude Managed Agents (a beta API) come from neighboring packages. `BetaManagedAgentsGitHubRepositoryResourceParams`, which describes a repository to mount into a session, is in `com.anthropic.models.beta.sessions`. `ResourceUpdateParams`, which you use to rotate a mounted repository's authorization token, is one level deeper, in `com.anthropic.models.beta.sessions.resources`. A file that does both jobs needs both imports:

```java
import com.anthropic.models.beta.sessions.BetaManagedAgentsGitHubRepositoryResourceParams;
import com.anthropic.models.beta.sessions.resources.ResourceUpdateParams;
```

The extra `.resources` segment matches the call that takes those params, `client.beta().sessions().resources().update(...)`.